**Preparing a Claude organization for HIPAA without outside steps**

Getting a Claude organization ready for HIPAA is now something that an eligible admin can do alone. Anthropic made this known through the Claude changelog, which tells customers: "You can now get a Claude organization ready for HIPAA on your own." The capability, offered to eligible admins on Claude Enterprise and the Claude Platform, is what the changelog calls self-serve HIPAA configuration.